The `max_tokens` parameter of the Claude Messages API, when set to `0`, turns a request into a cache pre-warm call, one that fills the prompt cache ahead of real traffic. The API reads the prompt into the model, writes the cache at any `cache_control` breakpoint, and returns immediately without generating output. The `usage` block comes back fully populated, alongside these response fields:

```json
"content": [],
"stop_reason": "max_tokens"
```